The `session` resource is where a vault gets attached in Claude Managed Agents (beta): the reference to a vault, which is one end user's collection of third-party credentials, is passed as a parameter for each session. This placement divides responsibilities cleanly. The `agent` resource is the level at which a developer manages the product, while the `session` resource is the level at which individual end users are managed.